Middleware in the Anthropic PHP SDK, the code you register to run around HTTP requests, sits inside the SDK's retry loop. It executes once for each HTTP attempt. When the SDK retries a Claude API request, the middleware runs again for that retry, so a call that takes three attempts invokes it three times.